The Individual Contributor License Agreement v2.2 for Claude for Legal says of itself that "It does not change your rights to use your own Contributions for any other purpose." A Contributor who signs it grants a license to Anthropic, PBC and to recipients of software that Anthropic distributes. Apart from that license, the Contributor reserves all right, title, and interest in and to their Contributions.